Tomás runs a small support desk for accounting software. To find the right help article, he pastes a customer's question into an embedding search script, pastes it again into a keyword search script, and compares the two lists by eye. He wants one call that does all of it.

The `Retriever` class from the multi-search RAG pipeline in Claude Academy's "Claude with Amazon Bedrock" course does that job as a coordinator. It works in four steps. First, it receives the user's question. Second, it forwards the question to both the `VectorIndex`, which performs semantic search with vector embeddings, and the `BM25Index`, which performs lexical search. Third, it collects the results from both systems. Fourth, it merges those results using a ranking algorithm, which in the course is Reciprocal Rank Fusion. Tomás would get a single ordered list back for each question.